A product manager added up seven daily counts of people using an internal skill and arrived at a weekly audience larger than the whole team. Anyone who used the skill on several days had been counted several times.

Rollup mode on the Claude API's Get Skill Usage endpoint, `GET /v1/organizations/analytics/skills`, avoids that trap. It is enabled by sending `starting_date`, and the endpoint needs a Claude Enterprise plan and a `read:analytics` key. Addable counters are summed across the days, but a distinct count is never summed where that could double-count. Its range value instead takes one of four forms: recomputed exactly over the window, approximate with typical error under 2%, null, or an exact per-day sum for creation-event counts, whose daily values cannot overlap. Each field's own description states which form applies, so he should check it before quoting a number.